A connection between an MCP client and an MCP server does not have to go through standard input/output on one machine. The Model Context Protocol (MCP) also lets the two communicate over a network protocol. The options include HTTP, WebSockets and various others. An application whose MCP client exchanges messages with a GitHub MCP server over WebSockets is using one of these network transports.